Six tools, split evenly, let Claude handle tickets and enhancements in a DevRev workspace. For tickets, the names are `create_ticket`, `update_ticket` and `get_ticket`, while enhancements are served by `get_enhancement`, `update_enhancement` and `list_enhancements`. These six appear in the tool list of the DevRev plugin on its page in the Claude marketplace on claude.com.